A technical writer wants to package a few custom commands for Claude Code and is staring at an empty directory, unsure which files must exist and which can be skipped. The README of anthropics/claude-plugins-official shows the standard structure that each plugin follows:

```
plugin-name/
├── .claude-plugin/
│   └── plugin.json      # Plugin metadata (required)
├── .mcp.json            # MCP server configuration (optional)
├── commands/            # Slash commands (optional)
├── agents/              # Agent definitions (optional)
├── skills/              # Skill definitions (optional)
└── README.md            # Documentation
```

Only `.claude-plugin/plugin.json`, which holds the plugin metadata, is marked required. Four parts are marked optional: `.mcp.json` for MCP server configuration, `commands/` for slash commands, `agents/` for agent definitions and `skills/` for skill definitions. `README.md` carries the documentation. Since his plugin consists of slash commands, he writes `plugin.json`, fills `commands/`, adds a `README.md`, and leaves out the MCP configuration, agents and skills.